**Q: I'm writing error handling for our connector inventory script. I planned to switch on the HTTP status alone, but where does the specific reason for a failure show up when I call `GET /v1/organizations/connectors`?**

Read `error.details.error_code` in the response body. On the Claude API's List Connectors endpoint, that field holds the endpoint-specific code, such as `too_many_connectors`, which is sent with HTTP 400.

The status alone is not enough, because other problems produce a 400 too. For example, an `organization_id` value that is neither a UUID nor an `org_`-prefixed ID returns a 400. The endpoint can also return the API's general HTTP errors, so handle those as well.

List Connectors is part of the beta Connectors API, available only to Claude Enterprise organizations without HIPAA readiness enabled. Every request needs `anthropic-beta: ce-connectors-2026-09-16`.